Test engineer Ngozi is writing a coverage checklist for her team's wrapper around an agent memory service on Amazon Bedrock. For the recorded revisions of memories she has tests for listing and reading, and she asks whether one more action on a single revision still needs a test.

One does: redaction. In the beta Memory Stores API of Claude Managed Agents for Amazon Bedrock, these revisions are memory versions, addressed under a memory store, and a memory version is redacted with a POST to its path plus `/redact`:

```
POST /anthropic/v1/memory_stores/{memory_store_id}/memory_versions/{memory_version_id}/redact
```

The path takes two IDs, one for the memory store and one for the memory version. Listing and retrieving memory versions both use GET, while redacting uses POST. Ngozi adds a test confirming that the wrapper sends POST, fills in both IDs and appends `/redact`.